**Lighting up a backdrop while the user presses**

Visual feedback for a press on an animated backdrop in the Desktop app's Code tab (Claude Code v2.1.326 or later) can live entirely in the mod's shader. You want a value that holds at `1` while pressed and dies away afterward, and `pointer.down * (1 - pointer.gone)` provides it. For an effect that evolves from the moment of the press, don't assume the first entry in `pointers` is the pressed one, because each press is added as a new pointer. Scan them all for `down` at `1`, then take elapsed seconds from `age`.

```typescript
for (const pointer of pointers) {
  light = max(light, pointer.down * (1 - pointer.gone))
}
```